The effort parameter, which steers adaptive thinking, has a default on the Claude API that depends on the model:

| Model | Default effort |
| :---- | :---- |
| Claude Fable 5 | `high` |
| Claude Fable 5.2 | `high` |
| Claude Opus 5.6 | `medium` |
| Claude Sonnet 5.6 | `medium` |
| Claude Haiku 5.5 | `medium` |

A Claude model with no default effort value listed does not support the parameter.